A university IT administrator wants to know which of his settings will still be in force when lab machines start Claude Desktop before the campus bootstrap server answers. A bootstrap server is the self-hosted HTTPS endpoint that sends each user's configuration.

Claude Desktop saves a small record from the last response it applied and uses it at the next launch until a new response is applied. When the response sets them, the record holds these values:

- `deploymentOrganizationUuid` and `deploymentDisplayName`
- `disableEssentialTelemetry` and `disableNonessentialTelemetry`
- `disableDeploymentModeChooser`
- `microsoftAuthBroker`
- `modelCatalogUrl`
- `quickEntryDefaultShortcut`
- some restrictions that the response turns on, for example `isLocalDevMcpEnabled` set to `false`

Only some restrictions are saved, so he can't assume that every one carries over. The record is also deleted when a user signs out. Where one of these settings must apply before the first response arrives, he puts it in the machines' own configuration too.